**Worked Example: From a Long Funder List to a Submission Timeline**

A researcher has more funders on her list than she can write for, so she opens a chat in Claude.ai and types:

> I'm planning grant submissions for next year and there are a lot of funders to choose between. Can you show me the tradeoffs in a way I can actually see — like, which ones are long shots for big money versus safer bets for smaller awards? Flag anything with a deadline coming up soon.

Claude answers with a chart in which each grant is a dot. What would be four columns in a spreadsheet is now carried by where a dot sits, how large it is and what color it has. She finds the long shots clustered at the upper-left and the safe bets at the lower-right.

Her next question is when to begin writing:

> Turn the next-90-days grants into a submission timeline. Work backwards from each deadline and tell me when to start each one.

Using the deadlines already on the chart, Claude writes a week-by-week schedule, counting back from each submission date to a start date.

Once one application has gone out, she reports it:

> I submitted the R03 yesterday. Redraw with that one marked as in-progress and re-rank what's left.

The redrawn chart shows the R03 as in-progress, and the other dots take their new ranks.